**The `key` prop on mod controls**

`key` identifies a control in a Claude Code mod's interface, and tests use it to press or type into that control. Every `Input` (text field) and `Select` (dropdown) must have one, such as `key: 'size'`. A `Button` may omit it when the button has a `label` prop or a single string child; the label value or that string then serves as its key.

```javascript
Input({ key: 'new-note', label: 'Note', value: '', onSubmit: addNote })
Button({ label: 'Add one', onPress: addOne }) // key is 'Add one'
```